The Admin API and the Claude Console both let an eligible Claude Platform organization delete a draining Amazon S3 storage destination in Enterprise Frontier Safeguards (EFS, beta), and either can need a follow-up. Through the Admin API, where the record is called an External Storage, the delete takes more than one call (Python SDK):

```python
client = anthropic.Anthropic()

deleted = client.beta.organization.external_storage.delete(
    "estrg_01SDCCSbTxrXDpWc1phhtcfK"
)
```

In the Console, select **Finish deleting** in the row's menu if the row remains a few minutes after **Delete**. Contact your Anthropic account team if it is still listed after an hour.